# Worked example: a Create Bundle request that times out

An administrator's script creates a Claude Tag Bundle through Anthropic's beta API. A Bundle has a name, a description and instructions, and it can hold Plugins, repositories, credentials and domains. The script sends:

```
POST /v1/organizations/claude_tag/bundles
```

The connection times out before a response arrives, so the script cannot tell whether the Bundle exists.

Resending at once would be a mistake. Two Bundles can share a `display_name`, which means a repeated request creates a second Bundle. After a timeout or a 5xx error, the right sequence is to wait briefly and then list the Bundles before sending anything again:

```
GET /v1/organizations/claude_tag/bundles
```

List Bundles returns the organization's Bundles newest first by `created_at`, so a Bundle made moments ago is near the start. The list leaves out any Bundle that Claude Tag manages for itself.

Two outcomes are possible. If the list shows the new Bundle, the first request succeeded and the script moves on. If it does not, the script sends Create Bundle again.

Suppose the second attempt succeeds. The Bundle that results grants nothing and is not attached to anything. Suppose it returns 400 instead. One stated cause is the limit on quantity: Create Bundle returns 400 if the organization already has 400 or more Bundles.